**Who does what: the middleware, the Claude API, and your code**

Three parties share the work when a Claude SDK uses client-side refusal fallback, the beta feature that retries a `stop_reason: "refusal"` response on models you list. It exists for Python, TypeScript, C#, Go, Java, PHP, and Ruby, but not for the Rust SDK or the `ant` CLI.

**The middleware merges streams.** Events from a fallback model join the stream you already opened. Your handler can count on a single `message_start`, a `fallback` block wherever one model hands over to another, and `usage.iterations` inside the final `message_delta`.

**The middleware also clears its markers.** Save responses exactly as received. Before a later request leaves, the middleware deletes the `fallback` blocks from the history. That convenience belongs to the middleware alone: a client lacking it forwards the blocks, and the API requires a `server-side-fallback` beta in that case. Whether other blocks in a handover turn get removed depends on the SDK language.

**The API filters older reasoning.** For turns that have no `fallback` block, the middleware leaves thinking blocks as they are. The API discards those that the fallback model is unable to read.

**Your code keeps threads out.** Neither party resolves the conflict between fallback and message threads. A thread keeps one model, while the retry carries a new `model` and the same `thread`. For a continue request, the result is `thread_fingerprint_mismatch`. Send requests with no `thread`, and switch the thread off in the tool runner, where it is on by default.